Three reviews per pull request, each at `high` effort, is the default workload when Claude Code tests `/code-review` against bugs that are already known. The reviews cover all of the past pull requests in the test set, and their output is checked for those bugs. You start the process by approving the run when Claude proposes it. This run is what the public beta `/eval-builder` command calls an eval.